# Configuration review: a third-party deployment moving to Claude Desktop v6.6395.0

An administrator submitted a third-party deployment's settings for review against the changes in Claude Desktop v6.6395.0 (2026-11-17). The app configuration is a script-installed file. The reviewer left five comments.

**1. `disabledBuiltinTools` lists `ProposeGoal`. Not blocking.**
The release switched `disabledBuiltinTools` and `builtinToolPolicy` to the tool name `SetGoal`. Your `ProposeGoal` entry is still accepted, but `SetGoal` is the current name.

**2. `remoteFileDownloads` (beta) is unset. Blocking if you expect `limited`.**
Unset, this key now allows all but blocked file types from SSH hosts and WSL in Code. Device policy for the app, a configuration server, Admin Console or managed Claude Code settings would keep it `limited`. Your script-installed file doesn't, so write `limited` into it.

**3. The `environment` list under `autoMode` lacks `"$defaults"`.**
In Claude Code's `managed-settings.json`, that list now replaces the built-in entries, as in a terminal, and Auto mode may judge some actions differently. Add this item beside your own entries to keep the built-in ones:

```json
"$defaults"
```

**4. `coworkEgressAllowedHosts` is an empty list and `builtinBrowserEnabled` is unset.**
The browser is off by default, and in that state Code-tab preview pages now follow the host list. Any list other than `*` counts, including your empty one, so content from unlisted hosts stops loading and a notice says so. Loopback addresses always load. Leaving the list unset would change nothing.

**5. `allowedWorkspaceFolders`. Informational.**
In local Code sessions, Claude can now use the Read tool on a long tool result that its own session saved, although that file is outside your listed folders.